The `tools` argument of Ruby's `tool_runner` holds tool instances rather than classes, so each `Anthropic::BaseTool` subclass appears with `.new`. It is passed together with `model`, `max_tokens` and `messages` to the beta tool runner of the Claude API's Ruby SDK, which executes the tools Claude calls. Text in a yielded message's `content` is identified with `block.is_a?(Anthropic::Beta::BetaTextBlock)`.

```ruby
runner = client.beta.messages.tool_runner(
  model: Anthropic::Model::CLAUDE_OPUS_5_6,
  max_tokens: 1024,
  tools: [GetWeather.new, CalculateSum.new],
  messages: [{role: "user", content: "What's 15 + 27?"}]
)
```